**Where can I see everything that's inside a Claude plugin I added?**

Go to your plugins list at claude.ai/customize/plugins/yours and open the plugin. Its page lists what it contains, grouped by kind:

- skills, which are instructions Claude follows when a task matches
- commands, which are named actions
- connectors, which give access to an external tool or data source
- agents, which are specialists Claude can hand part of a task to

Not every kind runs everywhere: chat, Cowork, and Claude Code each load only the components they support.